**Q: How long does Claude keep what it finds in enterprise search, and how do I get rid of it?**

Search results are retained with the chat they belong to. In the enterprise search project ("Ask Your Org," on Claude's Team and Enterprise plans), you delete search data by deleting the associated conversation. For example, removing the chat where you asked for a summary of the Q4 roadmap discussions deletes the search data tied to that chat.

Enterprise organizations may have custom data retention policies that apply to all conversations, including those within the search project. If you're on an Enterprise plan, check with your organization's Owner for the details of any such policy.